**Listing federation issuers from a shell**

To fetch your organization's federation issuers from the command line, put an `org:admin`-scoped OAuth access token in the `Authorization: Bearer` header and request the Claude API URL below. An Admin API key in that header is not accepted, so the environment variable has to hold the OAuth token.

```bash
curl https://api.anthropic.com/v1/organizations/federation_issuers \
    -H 'anthropic-version: 2026-10-21' \
    -H "Authorization: Bearer $ANTHROPIC_API_KEY"
```

This command calls the beta endpoint named List Federation Issuers.